Franchise managers of a bakery chain type their own country and time zone into a form, and the app builds a local-trends agent for each shop. A few saves fail, although every site name is a clean hostname.

On Claude Managed Agents, a well-formed `web_search` or `web_fetch` config can still get a 400 `invalid_request_error` for provider-dependent reasons, on agent create or update and on a session create or update that supplies `tools`. There are three:

- A listed domain is one that Anthropic's crawler may not access.
- `user_location.timezone` is not a valid IANA zone.
- `user_location.country` is unsupported, and the message ends `not a country the search provider supports`.

A manager's free text such as "Pacific Time" should map to an IANA name:

```json
{ "type": "approximate", "country": "US", "timezone": "America/Los_Angeles" }
```

`user_location` needs only one optional field, so an unsupported `country` can be left out if another remains.